The three sampling parameters `temperature`, `top_p`, and `top_k` come out of every Messages API request during a migration to Claude Haiku 5.5. The step applies whichever model the code starts from: Claude Haiku 4.5, Claude Haiku 3.5, or Claude Haiku 3. The instruction is removal of the fields, not a change to their values. A migrated request contains none of them:

```json
{
  "model": "claude-haiku-5-5",
  "max_tokens": 16000,
  "messages": [{ "role": "user", "content": "Classify this review." }]
}
```